A consultant is hired to modernize a ski resort's lift-status chatbot and wonders how much of the job she can finish without calling the client. The bot uses the `anthropic` Python SDK, and moving it from 0.x to 1.x involves two kinds of work. Most breaking edits are mechanical, and a type checker flags nearly all of them once 1.x is installed. The rest are choices that belong to the project owner:

- the Python floor (3.10 or later) and the CI matrix;
- rewriting `httpx` imports versus calling `httpx2.alias_httpx()`;
- whether any call relies on `temperature`, `top_p` or `top_k`;
- which model serves calls ported from `completions.create`;
- headers sent twice under different casings;
- Amazon Bedrock regions, and code that consumed Bedrock invocation metrics.

She makes the mechanical edits herself and lists these six items for the resort to decide.